Finding an organization's heaviest Claude consumers takes no client-side sorting, because the beta Usage and Cost Analytics API returns the biggest rows of the full date range first. To see the smallest first, a request sets `order=asc`. The quantity being compared is chosen with `order_by`. This Python SDK call ranks actors, the identities that requests are attributed to, by request count:

```python
rows = client.beta.organization.analytics.usage.list(
    starting_at="2026-09-01T00:00:00Z",
    ending_at="2026-10-01T00:00:00Z",
    group_by=["actor"],
    order_by="requests",
    limit=25,
)
```